`helm upgrade cma-server` deploys just the server chart during a database restore of self-hosted Claude Managed Agents on Kubernetes, starting the old release's server without its sandboxes. Run it from the top directory of the old release's archive:

```bash
helm upgrade cma-server kubernetes/server/chart --namespace cma-server -f cma-server-values.yaml --wait
```

There is an exception for autoscaling. If you use it, the usual `helm upgrade` doesn't start servers that are stopped, and you start them with the separate two-step procedure for autoscaled servers.